Define, extract, validate, report: these are the four steps that `SKILL.md` orchestrates in Anthropic's clinical-note-extract skill, part of the experimental Claude for Healthcare plugin. The same path applies whether there is one note or many. A schema goes to `workflows/extract-batch.js`, which assigns each note its own no-tools worker and produces schema-enforced records. A validation pass then checks the quoted spans and looks up codes system by system, and a report follows.